**I've been chatting out loud with Claude on my commute, thinking it was separate from my normal allowance. Does talking use up my limit?**

It does. Conversations in voice mode, Claude's beta feature for speaking and listening instead of typing and reading, count toward your regular usage limits. Those limits are set by your subscription plan.

Voice mode is available on Free, Pro, Max, Team, and Enterprise, so whichever of those plans you have, your spoken conversations draw on that plan's ordinary limits. Your commute chats are therefore part of your normal usage, whether you hold them on Claude Mobile, Claude Desktop, or the web.